**My chat app on Claude Sonnet 5.5 carries all its old thinking forward. Won't that clutter hurt the answers? I figured I could just switch thinking off later to stop paying for it.**

Retained thinking blocks have no negative effect on model performance, so answer quality isn't the concern. They also help with prompt caching, because keeping them allows cache hits across the conversation. The trade-off is space: Claude Sonnet 5.5 keeps thinking from all earlier turns by default, and those blocks take up more of the context window.

Turning thinking off is not a reliable way to remove that cost. Blocks from earlier turns can still remain in the context with thinking off, and the Claude API can bill them as input. To change what is kept, use thinking block clearing.